**Admin runbook: deploying and removing Claude for Google Workspace**

Claude for Google Workspace (beta; Pro, Max, Ultra, Team, and Enterprise plans) is the Marketplace extension that puts a Claude sidebar in Docs, Sheets, and Slides. It can be installed per user or for an organization. The Google Workspace admin's Marketplace settings determine which route is open; the Claude plan has no bearing on that choice.

**Deploy centrally (super administrator)**

1. Signed in as a super admin, open the Claude listing in the Google Workspace Marketplace.
2. Click "Admin install," then "Continue."
3. Select "Everyone at your organization" or "Certain groups or organizational units," and pick the recipients.
4. Review the data access and terms, tick the agreement box, and click "Finish."
5. Ask users to reload open files. Claude shows up under Extensions, and users install nothing themselves.

**Deploy where Marketplace apps are blocked**

Many organizations block Marketplace installs by default. Two options remain:

- *Allowlist.* In the Google Admin console, under Apps, Google Workspace Marketplace apps, Settings, set Marketplace access to "Allow users to install and run only allowlisted apps." Then add Claude under Apps list, Allowlist app. Users can then install it for themselves.
- *Admin install.* Follow the central steps above, which work even while user installs are blocked.

**Remove**

In the Google Admin console, go to Apps, Google Workspace Marketplace apps, Apps list, select "Claude," and click "Uninstall app." The removal reaches all users the next time they reload a file.